**Q: My understanding is that Claude reads the complete instructions of every Agent Skill as soon as it starts. Is that how it knows what's available?**

No. At startup Claude loads only each Skill's metadata, meaning its name and description, and that is enough to determine which Skills are available. This is the same metadata that the list call of the Skills API in the Claude API returns.

The design is called progressive disclosure, and metadata loading is its first level: Claude discovers the Skills while leaving their full instructions unloaded. The second level comes when a request matches a Skill. Ask for a presentation, for example, and the full instructions of the PowerPoint Skill (`pptx`) are loaded at that point.